**How to review an iOS build that uses the Zoom Meeting SDK React Native wrapper**

These steps draw on the iOS setup notes in the partner-built Zoom plugin for Claude, published in the `anthropics/knowledge-work-plugins` repository. They apply to a React Native app that uses the Zoom Meeting SDK through its React Native wrapper package.

1. **Start from your React Native version.** Note which version the app runs on. The Zoom plugin's notes advise confirming the iOS deployment target against that version, and they give the same advice for the settings in the Podfile, the file that lists the iOS project's pods (native dependencies).

2. **Compare your Podfile with the sample.** The notes report that the Podfile in the package's sample project has two things in it: React Native integration and the required permissions pods. Look for both in your own Podfile, and keep the version check from step 1 in mind when borrowing any setting from the sample.

3. **Decide whether the optional init fields apply.** Ask whether the app needs a custom resource path or a screen-share style setup, because those are the cases for which the notes call these fields relevant. The wrapper supports `bundleResPath`, `appGroupId` and `replaykitBundleIdentifier` as init fields, and none of the three is mandatory.

As an example, a team adding a screen-share style setup to its iOS app would review the three optional fields in step 3 and would still confirm its deployment target and Podfile settings against its React Native version.